**Worked example: three planning requests in an HR headcount model with Claude for Excel**

The Claude Academy HR headcount planning tutorial uses a workbook with four linked tabs: Assumptions, Headcount, Compensation and Summary. Three of its prompts show how Claude for Excel, the spreadsheet sidebar offered on all paid Claude plans, extends such a model.

**Request 1: a what-if scenario.** A what-if scenario changes one assumption to see its effect on everything that depends on it.

```
Update the plan to assume 15% attrition instead of 10%. Show me what changes across departments.
```

Claude updated the model and returned a before/after comparison by department, which showed the teams hit hardest. In general, it recalculates and summarizes what shifted across departments, totals and downstream calculations.

**Request 2: a pivot table and chart.**

```
Create a pivot table showing headcount by department and level, then add a stacked bar chart to visualize it.
```

This plain-language description produces the pivot table from the headcount data and the stacked bar chart. Claude also reports what stands out, such as which job level has the most people and where they are concentrated.

**Request 3: a cost column.**

```
Add a column that calculates the fully-loaded cost per employee using the rates on the Assumptions tab.
```

Claude wrote formulas that pull benefit rates from the Assumptions tab and apply a bonus percentage according to job level:

| Job level | Bonus |
|---|---|
| Individual contributors (ICs) | 10% |
| Managers | 15% |
| Directors | 20% |